Three months after his team adopted an AI coding tool, an engineering manager is asked by his vice president how much people use it and what it has contributed. So far he has only anecdotes from standups.

Contribution metrics in Claude Code gives him a place to look. The feature shows a team's usage patterns and productivity gains in a single dashboard. Among the things it includes are pull requests and committed code written with Claude Code's help, so he can point to work that reached the repository.

Contribution metrics is in beta. Anthropic lists it with the Claude Team plan, and the Enterprise plan includes everything in Team.